**Q: My understanding is that auto mode in Claude Code lets sandboxed Bash commands straight through as long as `sandbox.autoAllowBashIfSandboxed` is set. Still true?**

Not since Claude Code 2.1.345. Auto mode now checks sandboxed Bash commands like any other command. The `sandbox.autoAllowBashIfSandboxed` setting no longer approves them in auto mode, and an ask rule that covers all of `Bash` asks for sandboxed commands too.

The same release narrowed which hooks auto mode listens to. It ignores approvals that come from the hooks of skills, commands and agents. Hooks defined in your settings and hooks from plugins can still approve.